**While adding a feature to the Anthropic SDK for Python I also fixed an unrelated typo-level bug, reformatted a file, and `uv.lock` changed along the way. Can all of that ride in one pull request?**

No, it needs to be separated. The CLAUDE.md of anthropic-sdk-python requires one logical change per pull request, and it names the three things you describe as belonging elsewhere: unrelated fixes, formatting, and incidental `uv.lock` changes.

In your case the feature stays in the PR, and the unrelated bug fix, the reformatting and the stray `uv.lock` diff come out of it. The guide's qualifier for `uv.lock` is "incidental", so the rule addresses changes that merely came along with the work.